**Tool names are case-sensitive in web fetch URL source lists**

Letter case matters when a configuration identifies a tool whose results should, or should not, supply fetchable URLs to a Managed Agents agent on Amazon Bedrock. The comparison is exact, so "Web_Search" is not the same as "web_search". In the `anthropic_beta_bedrock_agent` resource of the Anthropic Terraform provider, this applies to the `name` string, which each entry of `only.tools` and `except.tools` under `web_fetch.url_sources.server_tool_results` must include.

```terraform
server_tool_results = {
  only = { tools = [{ name = "web_search" }] }
}
```